A warehouse inventory product is written in Java, and its agent's tools run on company servers through the `ant` command-line worker. The team attached saved supplier notes to a session, but the agent finds no such files in its sandbox.

The cause is the choice of worker. In a Claude Managed Agents self-hosted environment, memory stores (Anthropic-held memory files attached to a session) are downloaded and synced by the SDK worker, and only the Python, TypeScript and Go SDKs do this. The `ant` CLI worker does not mount stores. Switching to the team's own language would not help, because the C#, Java, PHP, Ruby and Rust SDKs don't mount them either.

The team needs a worker in a supported SDK: `EnvironmentWorker.run()` for an always-on loop, or `handle_item()` / `handleItem()` / `HandleItem()` as the entrypoint of a per-session container. The work item's `secret` must be passed through.